**I've got a folder of old redlines our associates did. Worth giving those to Claude when I set up a contract review Project, or is the playbook enough?**

They're worth including, though they aren't required. The required materials for a contract review Project in Claude are your playbook or guidelines, a standard template and any lists of prohibited or flagged terms. Sample redlines and completed review comments are optional extras. What they add is evidence of how your team works in practice: they help Claude learn your commenting style and your severity calibrations, meaning how seriously your reviewers rate each kind of issue. Without such examples, you can still proceed with the core materials.